**Decision guide: adopting the Cookbook's `ContextualVectorDB` for a RAG project**

`ContextualVectorDB` is a Python tutorial class from the Claude Cookbook contextual retrieval guide (September 13, 2024). It embeds each chunk together with a short Claude-written description of that chunk. These questions help in judging whether it fits as written.

**Are accounts with two providers available?** The class needs both. It builds a `voyageai.Client` for embeddings and an `anthropic.Anthropic` client for generating contexts, so documents are sent to Anthropic and chunk text to Voyage AI. Keys can be passed as `voyage_api_key` and `anthropic_api_key` alongside `name`, or left as `None` to fall back on the `VOYAGE_API_KEY` and `ANTHROPIC_API_KEY` environment variables.

**Do its built-in features cover the job?** There are four:

| Need | Feature |
|---|---|
| Contextualize several chunks at once | Parallel processing with `ThreadPoolExecutor` |
| Avoid repaying for the same document | Automatic prompt caching |
| See cache performance and savings | Token tracking |
| Keep results between runs | Embeddings and contextualized metadata saved to disk |

**Is the untouched chunk needed after retrieval?** It is kept. Metadata holds the raw chunk in `original_content` and Claude's description in `contextualized_content`, next to the identifiers `doc_id`, `original_uuid`, `chunk_id` and `original_index`.

**Can the embedding model take longer input?** The embedded string is longer than the chunk, because the context leads it:

```python
f"{contextualized_text}\n\n{chunk['content']}"
```

Some embedding models have fixed input token limits. If retrieval gets worse after adding context, the combined text may be getting truncated, and an embedding model with a larger context window is worth considering.